Norwegian Bank Investment Management (NBIM) is the manager of Norway's sovereign wealth fund. Anthropic's financial services guide to building autonomous AI agents puts the fund at $1.8 trillion and describes it as the world's largest sovereign wealth fund. According to the same guide, the fund trades around the clock across global markets and pays for 20% of Norway's state budget. NBIM appears in the guide as a real-world example of a financial organization that deployed Claude.